Suppose a Claude Managed Agents environment should be frozen as read-only while the sessions already using it carry on. Archiving produces that outcome. It differs from deletion, which is possible only when no session references the environment. With the Anthropic Java SDK, the beta method for this is `archive` on `client.beta().environments()`, and its argument is the environment ID.

```java
// read-only from here on; existing sessions continue
client.beta().environments().archive(environment.id());
```